Late on release day, Owen, a freelance developer, has a dozen small Railway chores to get through in Claude Code. He doesn't want to click "approve" for every log query, but he is also nervous that an assistant with no prompts at all could wipe out his client's database.

The Railway plugin for Claude Code treats these two cases differently. It comes with a built-in hook that auto-approves Railway CLI (command-line) and API commands, so the user doesn't need to confirm each one manually. Destructive actions are the exception: they still require explicit confirmation. The commands behind a request such as "Show me the logs for my API service from the last hour" can therefore proceed without Owen's sign-off on each, while anything destructive waits for him to confirm it.